**Where should Claude's commands execute?**

Shell commands that your own application carries out, in a persistent session that keeps its state from one command to the next, belong to the bash tool (`bash`), a client tool in the Claude API. Data analysis and file generation that should happen in a sandboxed container, with no handler code on your side, belong to the code execution tool (`code_execution`). That second option is a server tool, and it handles both Python and Bash.